In an ad platform's CSV export, `Cost`, `Total spent` and `Amount spent (USD)` are all common names for spend. `Impr.` stands for `Impressions`; `Link clicks`, `Clicks (all)` and `Clicks` hold clicks; `Conversions`, `Leads`, `Purchases` and `Results` hold results. `Cost / conv.` and `Cost per result` give the cost per result, which can also be computed. Dates are usually found in a header row above the table rather than a column. Since platform and export settings change these names, Anthropic's Small Business plugin has its ad-manager skill instruct Claude: "Map, do not assume."